The title says it is a confidentiality agreement, but the operations head of a coffee importer finds pricing commitments and a promise to deal with only one broker inside it. He wonders whether it can go through the usual quick approval.

Anthropic's legal plugin addresses this in its `triage-nda` skill, which has Claude sort each incoming NDA (non-disclosure agreement) into GREEN for standard approval, YELLOW for counsel review, or RED for full legal review. One RED trigger is that "The document is not actually an NDA." The skill applies this when a document contains substantive commercial terms, exclusivity, or other obligations beyond confidentiality.

The importer's document has both commercial terms and exclusivity, so its contents place it in RED whatever its title says. The routing for RED is not to sign, with negotiation, a counterproposal, or rejection to follow.